**Q: When I ask Claude to start an analysis through the 10x Genomics extension, where does that request go? And which kinds of experiments is it meant for?**

Your request becomes an action on the 10x Cloud Analysis platform. The 10x Genomics extension, installed in the Claude Desktop App, translates what you say in conversation into operations on that platform, and you authenticate with your 10x Cloud Analysis account during setup. It streamlines workflows for three kinds of analysis: gene expression, cell multiplexing, and CRISPR screening. If your project falls into one of those, you can configure and launch the Cell Ranger pipeline by describing it to Claude.